**I want to pin a Claude Managed Agents agent to a fixed release of our custom skill. How can I see which versions exist?**

Use List Versions in the Claude Platform Skills API, `GET /v1/skills/{id}/versions`, substituting your skill's ID:

```
GET /v1/skills/skill_abc123/versions
```

The call is scoped to the one skill named in the path. For pinning, the skill reference passed to `agents.create()` has a `version` field that takes either `"latest"` or a specific version number, and omitting it means `"latest"`. Sending `POST` to this same path creates a version.